The original messages ahead of a `compaction` block are what let the Claude API match an async tool call with results that arrive later. If a call is running when threshold compaction (beta, `compact_20260112` edit) produces the block, meaning its latest `tool_result` before the block has `status: "running"`, return the block as usual and leave every earlier message in place. Continue to send them after the call ends. The call then takes its later results normally, whether or not the block holds a summary. Remove them and the request fails with the `unexpected tool_use_id` error.